Switching from `app.example.com` to `login.example.com` looks minor, but on a live OAuth app for Sign in with Claude (beta) it leaves test users as the only people who can sign in. Everyone else waits for Anthropic's approval, even if you undo the edit. Dropping or adding `www.` has the same effect, as does adding or removing the address altogether. The value that triggers this limit is the homepage's hostname.